Yuki onboards engineers at a robotics startup. She keeps a sticky note of team conventions on each new hire's monitor, and she has a little script that prints build information she wishes stayed visible while they use Claude Code.

Three Claude Code interface settings can carry this. `statusLine` runs her own command to render a status line below the prompt, which is where the script's output can appear. `spinnerTipsOverride` adds her own tips to the rotation shown in the spinner while Claude works, or replaces the built-in tips altogether, so the sticky-note advice can live there. `spinnerVerbs` adds to or replaces the verbs shown while a turn runs, if she wants the team's own vocabulary.

All three keys can go in any settings file: user, project (`.claude/settings.json`), local or managed.